# Troubleshooting: A Managed Agents Tool Call Never Proceeds (Rust SDK)

**Symptom.** A Claude Managed Agents session (beta) emits a tool call on its event stream and the call goes no further.

**Check first.** Look at `evaluated_permission` on the `AgentToolUse` or `AgentMcpToolUse` event. A value of `Some(Permission::Ask)`, where `Permission` aliases `BetaManagedAgentsAgentEvaluatedPermission`, means the call has paused for your approval. This can happen under the `auto` permission policy. A loop whose wildcard arm swallows these events never answers them.

**Fix.** Send a tool confirmation. It travels the same route as a user message: an event from `BetaManagedAgentsEventParams`, placed in `EventSendParams` with the session ID and passed to `events.send`. Below, `UserEvent` aliases `BetaManagedAgentsEventParams` and `Decision` aliases `BetaManagedAgentsUserToolConfirmationResult`.

```rust
let events = client.beta().sessions().events();
let send = |event: UserEvent| {
    events.send(EventSendParams::builder().session_id(&session.id).events([event]).build())
};
let confirm = |id: &str, allowed: bool| {
    let decision = if allowed { Decision::Allow } else { Decision::Deny };
    send(UserEvent::user_tool_confirmation(id, decision))
};
```

Add these arms to the `match`, where `Event` aliases `BetaManagedAgentsStreamSessionEvents`:

```rust
Event::AgentToolUse(call) if call.evaluated_permission == Some(Permission::Ask) => {
    confirm(&call.id, approve(&call.name, &call.input)).await?;
}
Event::AgentMcpToolUse(call) if call.evaluated_permission == Some(Permission::Ask) => {
    let name = format!("{}/{}", call.mcp_server_name, call.name);
    confirm(&call.id, approve(&name, &call.input)).await?;
}
```

You write `approve` yourself; it asks a person or applies your rule. MCP calls include `mcp_server_name` alongside `id`, `name` and `input`, which lets the rule see the server as well as the tool. Do not cure the pause by allowing everything. An unattended run should deny.